**Want a $25 ceiling on a Claude Managed Agents session. Do I send `25`, `25.00` or `"25"`?**

None of those. Send `"2500"`. The `amount` is an integer written as a string, counted in minor units, which means cents. `"25"` would cap the session at 25 cents.

```json
{
  "agent": "agent_abc123",
  "environment_id": "env_abc123",
  "budget": {
    "type": "limit",
    "max_list_cost": { "amount": "2500", "currency": "USD" }
  }
}
```

`budget` is an optional field on the CreateSession request in the Managed Agents beta. It sets a hard dollar cap on the session's list-priced spend, and `USD` is the only accepted currency. Include it when you create the session, since a later update can change or remove a budget but never add one.